**Q: Our team works in Braze canvases all day, and I'm wondering whether adding the Braze connector to Claude gives us anything for them. What's on offer?**

Canvases are one of the 16 categories of Braze tools that the Braze connector for Claude provides access to. Its Claude marketplace listing shows four canvas tools:

- `get_canvas_list`
- `get_canvas_details`
- `get_canvas_data_series`
- `get_canvas_data_summary`

That is one more than the listing shows for campaigns, which have list, details, and data series tools but no listed counterpart to `get_canvas_data_summary`. Each of the four canvas tools starts with `get_`. The connector's limited write support applies to content blocks, email templates, and media library asset uploads, and canvases are not part of it.